**Q: Running Claude Managed Agents on Amazon Bedrock. `agent.custom_tool_use` events have no `evaluated_permission`. Why?**

Most likely none of the agent's custom tools (the ones your application executes) sets a `permission_policy`. On Amazon Bedrock and on a self-hosted Claude Managed Agents server, at least one custom tool of the agent must have that field. Otherwise the agent's `agent.custom_tool_use` events carry no `evaluated_permission`, the value your client reads to decide whether to run a call. Set the policy on at least one tool:

```json
{
  "type": "custom",
  "name": "get_weather",
  "description": "Fetch current weather for a city.",
  "input_schema": {
    "type": "object",
    "properties": {
      "city": { "type": "string", "description": "City name" }
    },
    "required": ["city"]
  },
  "permission_policy": { "type": "auto" }
}
```